# Decision guide: `query()` or `ClaudeSDKClient` in the Python Agent SDK

A Python program that talks to Claude Code through the Agent SDK uses either the `query()` function or the `ClaudeSDKClient` class. The first targets one-off tasks and the second targets continuous conversations. Five questions settle the choice.

**Is the job one exchange or many?** `query()` handles a single exchange and, by default, opens a new session for it. `ClaudeSDKClient` stays in the same session and carries multiple exchanges in the same context.

**Does a later request need the earlier conversation?** The client continues the chat automatically. With `query()` continuation is manual: each call begins a new conversation unless `ClaudeAgentOptions`, the SDK's configuration object, contains `continue_conversation=True` or `resume`.

**Must the program be able to interrupt?** Only `ClaudeSDKClient` supports interrupts. `query()` does not, so this requirement alone decides the matter.

**Who should look after the connection?** `query()` manages it automatically. `ClaudeSDKClient` hands the program manual control.

**Is the application interactive?** Chat interfaces call for `ClaudeSDKClient`. So does any flow in which the next action depends on Claude's response.

Three features give no reason to prefer either option, because both support them: streaming input, hooks, and custom tools.

| Need | Fit |
| :- | :- |
| A script that sends one task and exits | `query()` |
| A chat interface | `ClaudeSDKClient` |
| Interrupts | `ClaudeSDKClient` |
| A follow-up chosen from Claude's last answer | `ClaudeSDKClient` |
| Hooks, custom tools, or streaming input | Either |